`tool_search_tool_result_error` is the content type the Claude API uses when a tool search operation fails while executing. It sits in the `content` of a `tool_search_tool_result` block and supplies an `error_code` and an `error_message`. The HTTP status of such a response is 200.

```json
{
  "type": "tool_search_tool_result",
  "tool_use_id": "srvtoolu_01ABC123",
  "content": {
    "type": "tool_search_tool_result_error",
    "error_code": "invalid_tool_input",
    "error_message": "Invalid regular expression pattern: missing ) at position 1"
  }
}
```